**Decision guide: which part of the Lightspeed Claude Code webinar answers your question?**

Anthropic's on-demand webinar "Claude Code Best Practices: Power User Insights from Lightspeed Portfolio Companies" features power users who share advanced techniques, quantified insights on ROI (return on investment) and practical guidance on moving from traditional coding to AI-powered development supervision. Anthropic's description divides what viewers will learn into four topics, and each one suits a different question.

**If you want to see how experienced users work with Claude Code,** look to the topic on advanced Claude Code techniques. It covers real implementations of subagents, hooks and multi-agent workflows from power users.

**If your question is what changes and by how much,** the relevant topic is ROI and workflow transformation. Anthropic says it includes quantified productivity gains and comparisons of development processes before and after.

**For a team making the switch rather than a single developer,** the topic on scaling adoption strategies applies. It describes how senior engineers successfully transition teams from individual contributor workflows to AI supervision.

**When you want patterns drawn from paying customers,** turn to best practices from the field. Anthropic describes these as proven patterns from companies spending $10k+/year on Claude Code.

The first three topics line up with what the power users are said to share: techniques with the first, ROI insights with the second, and guidance on the shift toward supervision with the third. The fourth is defined by where its material comes from, namely companies at that spending level.